`/apollo:prospect`, a skill in the Apollo plugin for Claude Code and Cowork, proceeds in seven steps. It parses the ICP (ideal customer profile) that the user described, searches for companies, and enriches the top companies. It then finds decision makers at those companies and enriches the top leads. The sixth step presents the lead table, and the seventh offers the user next actions.